# How to turn on Claude Code contribution metrics

Contribution metrics report the pull requests (PRs) and lines of code that your organization ships with Claude Code's assistance. The feature is in public beta for Claude for Teams and Claude for Enterprise, and it leaves out usage that comes through the Claude Console API or third-party integrations. It works with repositories on github.com and is unavailable to organizations that have Zero Data Retention enabled or use customer-managed encryption keys.

Two people share the setup: a GitHub admin handles the app installation, and an Owner of the Claude organization handles the analytics settings.

1. **GitHub admin:** go to github.com/apps/claude and install the Claude GitHub app on the organization's GitHub account.
2. **Owner:** open claude.ai/admin-settings/claude-code and enable the Claude Code analytics feature.
3. **Owner:** stay on that page and switch on the "GitHub analytics" toggle.
4. **Owner:** finish the GitHub authentication flow, then pick the GitHub organizations that the analysis should cover.

At step 4, the GitHub organization you want may be missing from the list. In that case, ask one of that GitHub organization's owners to link it to your Claude organization.

The results appear on the Team and Enterprise dashboard at claude.ai/analytics/claude-code. Note the difference in roles: configuring the settings is an Owner's job, while both Admins and Owners can view the dashboard.